The tunnel client's connection marks the moment when the new Compose project goes live in a no-gap change to a Claude Enterprise MCP tunnel. That Docker Compose procedure starts a second project beside the first on a single host. As soon as the second project's `tunnel-client` connects in step 3, either project can take a member's call. The tool-call test comes afterward, in step 4, so members' calls may already be reaching the edited configuration before it has been tested. The first project stops only in step 5.